**`permission_mode` on Cowork's `tool_decision` event**

`permission_mode` records the permission mode that was active when a tool call's permission check began. Example values are `"default"` for **Manually approve**, `"auto"` for **Automatically approve** (the label Cowork uses for Auto mode), and `"bypassPermissions"` for **Skip all approvals**. The attribute is on the `tool_decision` event in Cowork's OpenTelemetry export, which is available on Team and Enterprise plans. Claude Desktop 3.1623.0 and later send it.